The Zoom Video SDK UI Toolkit is "optimized for fast, prebuilt UI", according to the UI Toolkit troubleshooting page in the Zoom plugin for Claude. The page adds that the toolkit isn't meant to expose every internal tile or control as a first-class primitive. Its answer to the request "I Need Granular UI Components" is that anyone who needs a fully custom layout should use the raw Zoom Video SDK and build their own UI.